**Q: We're on Claude Haiku 4.5 and planned to switch on server-side compaction next sprint. Any catch?**

The catch is the model. Server-side compaction, the Claude API feature that automatically summarizes earlier parts of a conversation so it can run past the context window limit, is available for Claude 4.6 and later models and for Claude Mythos Preview. Claude Haiku 4.5 is not in that group, so using compaction means moving to one of those models.

Plan for its status as well: on Claude 4.6 and later models and on Claude Mythos Preview, compaction is offered in beta.